An account manager worked out a client proposal with Claude through a long, messy brainstorm full of discarded ideas. He wants three coworkers to review the finished proposal, and he wonders whether sending it will put that whole back-and-forth in front of them.

Sharing the artifact sends them to the work alone. An artifact is what Claude builds and keeps open beside the chat, in this case a Claude Doc, and a shared one lives on a page that Claude hosts. Everyone opens the same page and sees the artifact and its comments. They don't see his conversation with Claude.

He clicks Share at the top right of the artifact and chooses what each coworker can do. Each person he invites needs a Claude account.